A speechwriting app streams a best-man toast from Claude Opus 5.6, and the reply breaks off mid-anecdote. Sending the partial toast back as the final assistant message, a prefill, would earn a 400 error on Claude 4.6 and later models and on Claude Mythos Preview.

The continuation belongs in the `user` message, along with the final text of the interrupted response:

```text
Your previous response was interrupted and ended with `[previous_response]`. Continue from where you left off.
```

The app replaces the placeholder with the toast's last words. This suits a groomsman who has already read half the speech and wants the rest.

A second path applies when the work is error handling or incomplete-response handling and there is no UX penalty: retry the request. The app's background job that prepares sample toasts takes this route, since nobody has seen the broken draft.